**Q: Coworker says she shared a Claude project with me. Where do I find it?**

Look in the "Shared with Me" tab, which lists the projects that other people have shared with you in Claude. Check your inbox as well, since you receive an email notification when someone shares a project with you. A project is a workspace with its own chats, knowledge base and instructions, and sharing one with members of an organization is available on Claude for Work plans (Team and Enterprise). What you can do after opening it depends on the permission you were given, such as "Can view" or "Can edit".